**Some text blocks in my Claude API response have no `citations` key, even though I enabled citations on the document. Bug?**

That is the expected structure. With citations enabled, the response's `content` holds several `text` blocks. A block stating a claim that your document supports carries a `citations` list. The wording that links those claims together arrives in blocks of its own, and those have no `citations` field. Your code should handle both kinds and read the blocks in order to rebuild the full answer.

```json
[
  { "type": "text", "text": "According to the document, " },
  {
    "type": "text",
    "text": "the grass is green",
    "citations": [
      {
        "type": "char_location",
        "cited_text": "The grass is green. ",
        "document_index": 0,
        "document_title": "Example Document",
        "start_char_index": 0,
        "end_char_index": 20
      }
    ]
  }
]
```